**Token counting as a resize pre-check**

Token counting, the Claude API endpoint for estimating token cost, applies an image block's `transformations` field. An embedded image with `"oversized_image": "error"` is rejected there exactly as the Messages API would reject it, which shows before inference whether the image fits without resizing. The check covers embedded images only. The endpoint rejects images supplied by URL or file ID instead of fetching them, so marked images of those kinds are checked only at Messages time.